When the callback reaches a car-wash subscription service, its server has nothing to compare against. The developer saved only the `request_uri` from the earlier server-to-server call and threw away everything else.

That call is a pushed authorization request (PAR), used in sign-in with Claude (beta) to send login values from the back end to `auth.claude.com`. The back end makes a new one on each click and stores four items in the user's session: `state`, `nonce`, the code verifier and the `request_uri`. In Python, the function that makes the request returns:

```python
return {
    "state": state,
    "nonce": nonce,
    "code_verifier": code_verifier,
    "request_uri": response.json()["request_uri"],
}
```

The `request_uri` goes into the redirect. The stored `state`, `nonce` and code verifier are then used in the next three steps: checking the callback, exchanging the code and validating the ID token.